Score losses from 3.4 to 34 points appeared for one model under the same change of setting, depending on the benchmark. The smallest was on HLE (30% less time per typical task) and the largest on an internal Anthropic defect-search benchmark (about a fifth of the cost). Between them sat DRACO at 13.3 points (84% less time) and internal physics problems at 14.0 points (47% less time). The change was `medium` to `low` effort on Claude Opus 5.5. For defect search, Claude Fable 5.2 gave up 4.3 points from `high` to `low` and cost 37% less.